Aiko leads a three-person design studio and wants the bot in the team's Telegram group to see every message, not just the ones addressed to it. She runs the Telegram plugin for Claude Code.

The setting is `requireMention`, inside the group's entry in `~/.claude/channels/telegram/access.json`. With `requireMention: true`, the bot responds only to @mentions and replies. Aiko needs `false`:

```jsonc
"groups": {
  "-1001654782309": {
    "requireMention": false,
    "allowFrom": []
  }
}
```

Setting `false` is not enough alone; it also requires disabling the bot's privacy mode via BotFather. Privacy mode is a filter on Telegram's servers, on by default, that delivers only @mentions and replies to a bot. Aiko messages @BotFather, sends `/setprivacy`, picks her bot and chooses **Disable**. Without that step, Telegram never delivers the other group messages, whatever the local file says.